Two methods start a new page in a .docx file built with the `docx` library, as shown in the DOCX Library Tutorial of Anthropic's resume-generator demo in claude-agent-sdk-demos. One is a property on the paragraph that should open the page:

```javascript
new Paragraph({
  pageBreakBefore: true,
  children: [new TextRun("This starts on a new page")]
})
```

The other is a manual break placed in a Paragraph's children, `new Paragraph({ children: [new PageBreak()] })`. Word cannot open a file in which that break stands outside a Paragraph, since the resulting XML is invalid, so `PageBreak` is never used on its own.